**How a judge model scores RAG answers in the Claude Cookbook**

Retrieval augmented generation (RAG) lets Claude answer questions from a knowledge base. The Claude Cookbook guide "Retrieval augmented generation", published July 2, 2024, tests such a system end to end by having a second model act as judge. In its recorded run, Claude 3 Haiku generated the answers and Claude 3.5 Sonnet judged them, so results on current models will differ.

For each question, the judge compares the pipeline's Generated Answer with a reference called the Correct Answer. Its verdict comes back as XML in this shape:

```xml
<content>
<explanation>...</explanation>
<is_correct>true</is_correct>
</content>
```

The `<explanation>` element holds the reasoning, and `<is_correct>` holds `true` or `false`.

Claude 3.5 Sonnet graded on substance in that run. Different wording and extra detail were both acceptable, provided the answer contained the reference's key information and did not contradict it.

Missing the key point had the opposite effect, even when the answer said something that may have been valid. One question concerned an advantage of prompt engineering. The evaluation set, written for Claude 3-era models, expected the point that a model can be adapted by placing domain-specific context in the prompt, with no retraining. The generated answer discussed resource efficiency and cost-effectiveness instead. The judge acknowledged that these might be real benefits, found the two answers substantively different, and returned `false`.